The front desk of a dental practice keeps getting nuisance calls, and the practice's IT contractor, Marcus, wants to manage unwanted numbers from his own admin tool.

According to the Phone API reference in the partner-built Zoom plugin for Claude (in Anthropic's knowledge-work-plugins repository), the Zoom Phone API has five Blocked List operations on two paths. Each is shown here with its operation ID, under the base URL `https://api.zoom.us/v2`:

```
GET    /phone/blocked_list                   listBlockedList
POST   /phone/blocked_list                   addAnumberToBlockedList
GET    /phone/blocked_list/{blockedListId}   getABlockedList
PATCH  /phone/blocked_list/{blockedListId}   updateBlockedList
DELETE /phone/blocked_list/{blockedListId}   deleteABlockedList
```

Marcus creates a blocked list with POST and lists the existing ones with GET on the shorter path. To read details, update or delete one, he adds its `blockedListId` to the path. The create operation is summarized as "Create a blocked list", although its ID reads `addAnumberToBlockedList`.